**Worked example: cost per pull request for Claude Code on API billing**

The Claude Code ROI guide in the anthropics/claude-code-monitoring-guide repository defines cost per PR as total costs divided by the pull request count over a time period.

The numerator comes from `claude_code.cost.usage`, Claude Code's telemetry metric for cost per session in USD. In Prometheus, the guide totals it across all sessions with this query:

```promql
sum(claude_code_cost_usage_USD_total)
```

The denominator comes from `claude_code.pull_request.count`, which counts PRs created during Claude sessions. The guide gives that metric a high reliability rating as a strong sign of feature completion and development velocity.

API usage is pay-per-token, its cost varies by model, and the guide recommends it for custom integrations and batch processing. Take an imaginary period with 2 million input tokens, 1 million output tokens and 7 PRs, and apply the per-million prices that the guide listed:

- Haiku 3.5 ($0.80 input, $4.00 output; fastest, cheapest): $1.60 + $4.00 = $5.60, or $0.80 per PR.
- Sonnet 4 ($3.00 input, $15.00 output; balanced performance): $6.00 + $15.00 = $21.00, or $3.00 per PR.
- Opus 4 ($15.00 input, $75.00 output; most capable): $30.00 + $75.00 = $105.00, or $15.00 per PR.

This arithmetic leaves out cache tokens. The metric `claude_code.token.usage` splits consumption into input, output and cache types, which helps in understanding usage patterns and optimizing costs.

Cost per PR is one of four combinations in the guide. The others pair session count with PR count, pair token usage patterns with commit frequency, and read code edit tool decisions as developer confidence in Claude's suggestions. The guide's key insight is that built-in metrics work best alongside existing Git and project management data.